Ten versus eleven supported advisors separates two Sonnet versions, and the extra entry is `claude-sonnet-5-5`. Both versions can consult `claude-sonnet-5-6`, the three models Claude Opus 5.6, 5.5 and 5, and the six Claude Mythos and Claude Fable models at 5.2, 5.1 and 5. Leave out the Sonnet ID and what remains is exactly what a Claude Opus 5.6 executor accepts. The ten belong to Claude Sonnet 5.6 and the eleven to Claude Sonnet 5.5, each acting as executor (the model doing the task) in the Claude API's beta advisor tool.